**What does a Claude API response look like when it wants to call my tool?**

Look for a `stop_reason` of `tool_use` and at least one `tool_use` block in `content`. Every such block has three fields you need: `id`, a unique identifier that you later use to match your result to the call; `name`, the tool being called; and `input`, an object that follows that tool's `input_schema`. A `text` block can appear ahead of it, so don't assume the first block is the call.

```json
{
  "id": "msg_01Aq9w938a90dw8q",
  "model": "claude-opus-5-6",
  "stop_reason": "tool_use",
  "role": "assistant",
  "content": [
    {
      "type": "text",
      "text": "I'll check the current weather in San Francisco for you."
    },
    {
      "type": "tool_use",
      "id": "toolu_01A09q90qw90lq917835lq9",
      "name": "get_weather",
      "input": { "location": "San Francisco, CA", "unit": "celsius" }
    }
  ]
}
```